**`iat`, `nbf`, `exp` and `jti` in a workload authorization grant**

These four claims are set by Anthropic in every Claude Managed Agents workload authorization grant, the JWT that an agent's token request carries to your authorization server (beta, available by request). `iat` is the issue time, `nbf` the not-before time, `exp` the expiry time and `jti` a unique ID. A grant expires at most 45 seconds after it's issued, as in this example:

```json
{
  "iat": 1796745600,
  "nbf": 1796745585,
  "exp": 1796745645,
  "jti": "K7QZ3M2XVBN4WJ5RT6YHCD2PLE"
}
```